Voluum is a performance-marketing tracking and analytics platform. It has a plugin listing in the Claude marketplace at claude.com/marketplace/plugins/voluum, where the summary line reads: "Manage and analyze your Voluum ad-tracking campaigns directly from Claude." The listing offers an "Add to Claude" link for connecting Claude to the platform, after which a user can work with Voluum campaigns from inside Claude.